Task IDs in SEP-1686 are client-generated, so a new request can arrive bearing a `taskId` that a different task has already used. What happens next depends on the receiver that handles the request. If it checks task IDs for uniqueness, it rejects the request with a message such as "Task ID already exists: 786512e2-9e0d-44bd-8f29-789f320fe840", under JSON-RPC code `-32602` (Invalid params). Without that validation, this error case does not apply. SEP-1686 is the MCP (Model Context Protocol) Tasks proposal, created 2025-10-20 and preserved as a record of the `2025-11-25` specification's experimental tasks feature.